Some hand edits to Claude Tag go through in claude.ai or Slack while others are turned down, even when an organization owner attempts them. The outcome depends on the type of change, whether it touches a setting, a channel, a Slack workspace or Enterprise Grid, or a Bundle, and an owner's role never lifts a refusal. This sorting comes from Claude Tag read-only mode, which accompanies the beta Claude Tag API for Claude Enterprise organizations and applies only while it is on.